Claude Code supports what Anthropic calls code onboarding, meaning getting familiar with a codebase that is new to the developer. Anthropic says the coding product maps and explains large codebases in a few seconds. It does this with agentic search, which it uses to understand a project's structure and dependencies, so the user does not have to manually select context files.